**My tool ran fine. In what format do I hand its output back to Claude, and how does Claude know which call it answers?**

Send it in the Messages API as a `tool_result` block with three keys: `type`, `tool_use_id` and `content`. The link to the original call is `tool_use_id`, which carries the `id` of the tool use block in which Claude requested the tool. In the Claude Cookbook's traditional tool calling loop, written with the Anthropic Python SDK, `block` is that tool use block and `result` is what the function returned:

```python
tool_use_id = block.id
content = str(result)
tool_result = {
    "type": "tool_result",
    "tool_use_id": tool_use_id,
    "content": content,
}
```

That loop turns the function's return value into a string with `str(result)` before placing it in `content`. The finished block goes back inside a message with the `user` role.